Auditing who belongs to a Claude Team or Enterprise organization, reconciling seat usage or keeping a team record outside Claude calls for a copy of the member list. Anyone with the Admin role or higher can download one, with fields such as each member's name, email address, role and seat type. In organization settings, open the Members section and click the button at the top labeled "Export CSV."